Mira writes a trade newsletter for hardware startups, and a reader asked her whether any AI lab had worked directly with a circuit board company to make its model better at electronics. She found a clear case. On December 12, 2025, Anthropic published an article titled "Making Claude a better electrical engineer." It describes a joint initiative between Anthropic and Diode Computers, a company that designs and manufactures custom circuit boards with AI. The stated aim of the initiative was to understand and improve Claude's ability to auto-generate reference designs. A reference design is the schematic that shows which supporting components a chip needs to operate and how they are wired. Mira could tell her reader the date, the two companies involved and the specific task they targeted.